**Q: When the Anthropic Java SDK builds a Claude tool from one of my classes, where does it get the tool's name and arguments? I don't see a place to type them.**

Both come from the class itself. The SDK can derive a tool definition automatically from the structure of an arbitrary Java class. It converts the class name to snake case to make the tool name, and it treats the class's fields as the tool's parameters.

```java
static class LookupOrder {
    public String customer;
    public String status;
}
```

This class yields a tool named `lookup_order`, and its two fields define the tool's parameters. One condition applies to the declaration: the class has to be top-level or a `static` nested class, because Jackson Databind, which the SDK uses to deserialize tool inputs, can't instantiate non-static inner classes.